The owner of a candle shop changed several prices last week and worries that a promotional caption could quote an old figure.

Anthropic's small-business plugin addresses this in its canva-creator skill, which sets a firm rule: a price in a caption comes from the value the connected storefront returns or from the approved content brief, never from memory.

The rule sits within the skill's asset inventory, where Claude gathers what is available for each social design. That means text from the brief (product names, offer copy, taglines, pricing) and product image URLs read from a connected Shopify or Square storefront during the pre-flight checks. It also includes photos already uploaded to Canva, listed with `GET /v1/assets`, photos on the owner's disk, and, on Canva Enterprise, brand kit colors and fonts.